Which identifier goes where? A junior developer on a laundromat machine-status app is writing the Java method that hands an agent's mounted GitHub project a new token, and her draft passes the session ID first and repeats the URL and folder. The Claude Managed Agents call in the Java SDK (beta namespace) is arranged differently:

```java
client.beta().sessions().resources().update(repoResourceId, ResourceUpdateParams.builder()
    .sessionId(session.id())
    .authorizationToken("ghp_your_new_github_token")
    .build());
```

The first argument of `update(...)` is the resource ID, meaning the ID of the mounted repository itself. The session ID travels inside the params, set by `.sessionId(session.id())` on `ResourceUpdateParams.builder()`. This update sets just the session ID and the new token, leaving out the URL and mount path. `repoResourceId` comes from `client.beta().sessions().resources().list(session.id())`, by reading `.asGitHubRepository().id()` on the repository's entry in `data()`.